Render machines at a small animation studio are physical servers, and a shot-notes tool on them should call the Claude API with a SPIRE-issued identity. The developer has seen setups built around Kubernetes sidecar containers and assumes a cluster is needed.

It is not. Workload Identity Federation with SPIRE works anywhere SPIRE Agent runs, including virtual machines and bare-metal hosts. On such hosts, run spiffe-helper as a system service alongside the workload. The helper fetches a JWT-SVID, the signed token identifying the workload, from the agent and refetches it before expiry. Point both the helper and the tool at one shared directory. In `helper.conf`, that directory is `cert_dir`:

```text
cert_dir = "/var/run/secrets/anthropic.com"

jwt_svids = [{
    jwt_audience       = "https://api.anthropic.com"
    jwt_svid_file_name = "token"
}]
```

The token then appears at `/var/run/secrets/anthropic.com/token`.